Telling `claude-opus-5-6` in a system prompt to look things up sparingly, or eagerly, shifts how readily it searches the web. Such wording steers the model without enforcing any number. When a Messages API application needs the searches in a turn held to a fixed count, the limit goes on the web search tool as `max_uses`, shown here in Python:

```python
tools=[{"type": "web_search_20250305", "name": "web_search", "max_uses": 5}]
```

The parameter is not available for web search in Claude Managed Agents.